The finance lead at a furniture wholesaler needs two things from the company's accounting system: year-to-date profit for a quarterly tax estimate, and a list of vendors paid during the year showing who has tax paperwork on file.

For a business on NetSuite, the tax-season-organizer skill in Anthropic's Small Business plugin uses a different tool for each need. The quarterly path pulls the profit and loss report via `ns_runReport`. The year-end path pulls vendor bill payments by payee via `ns_runCustomSuiteQL`.

Both capture the same fields as the skill's QuickBooks path. For the quarter, those are total income, total expenses and net income. For year-end, they include vendor name, total payments for the year, and payment dates and amounts. NetSuite vendor records carry a tax-ID field, and it stands in for the W-9 signal, the skill's indicator of whether a W-9 is on file.